**Decision guide: which Claude Data format fits the need?**

With a data warehouse or another app connected, Claude Data takes a plain-language question, writes the queries, and builds the answer as a dashboard, data story, narrated short video, or letter. It is available on Pro, Max, Ultra, Team, and Enterprise plans. The table matches common needs to a choice.

| Need | Choice |
|---|---|
| A quick, exploratory answer, such as how this week's signups compare with last month's | Dashboard |
| A story that readers scroll through, built from the numbers | Scrollyteller |
| A short video that walks through the numbers | Visual short |
| A written summary of the numbers | Visual analysis |
| Deeper analysis than a quick question calls for | Send the dashboard to another tool and continue there |

The first and last rows mark the boundary of the dashboard format. Dashboards are made for fast, exploratory questions. Once a question needs deeper analysis, the work belongs in another tool, and the dashboard can be sent there as the starting point.

**Where to begin.** Two entry points exist. A request can be typed into any chat with Claude, for example "Show weekly signups for the last six months, split by plan" or "Turn this quarter's revenue numbers into a data story." The alternative is the "Artifacts" tab: select "Data," then describe what to make. The choice doesn't affect where the work ends up, because everything created with Claude Data is saved in the Artifacts tab.